"Batch When Possible" is a practical rule in the Zoom plugin's singleton-hierarchy guide for the Zoom Windows Meeting SDK, kept in Anthropic's knowledge-work-plugins repository. Its reasoning is that Level 4 helpers, the deepest objects in the SDK's tree, exist specifically for performance. The guide labels ten individual room-creation calls on the `IBOCreator` pointer `creator` as slow and a single batch transaction as fast.

```cpp
// SLOW - 10 individual calls
for (int i = 0; i < 10; i++) {
    creator->CreateBreakoutRoom(roomNames[i]);
}

// FAST - 1 batch call
IBatchCreateBOHelper* batch = creator->GetBatchCreateBOHelper();
batch->CreateBOTransactionBegin();
for (int i = 0; i < 10; i++) {
    batch->AddNewBoToList(roomNames[i]);
}
batch->CreateBoTransactionCommit();
```